Exit code 4 from a Windows purge of the closed Claude Science desktop app, version 0.1.73 or later, occurs when the command ran without a terminal and had neither `--yes` nor `--quiet`. Nothing is removed in that case, and the program stays installed. These versions want a typed `yes` unless one of those two flags accompanies the command, which permanently deletes member data:

```
claude-science uninstall --purge
```